**Q: We're looking at the Jedify plugin for Claude. I'm assuming our people would still have to know which system holds the data before asking an agent anything. Is that right?**

Not according to Jedify's listing in the Claude marketplace, which says the opposite. Jedify connects an organization's metrics, entities, business rules, terminology and source systems into what it calls a Context Graph. The listing says this is done "so agents can reason, answer, and act with the right business meaning, without users needing to know where the underlying data lives." Going by that claim, a person could ask an AI agent a business question without first working out which source system stores the relevant data.